**I'm new to billing customers through Claude's linked billing. If the API rejects a request, does the customer still get charged, or do we? And what should I save when that happens?**

Neither of you pays. With linked billing, the Claude Platform OAuth beta feature that bills a request to a customer's linked Claude organization, a request that the Claude API refuses before Claude starts a reply bills no one.

For every refused request, log two things: the entire `error.message` and the request ID. On `/v1/messages` the ID is in the `request-id` header. On `/v1/chat/completions` it is in `x-request-id`, except that a `401` for an access token uses `request-id`. Anthropic support asks for a refused request's ID when the cause is one you can't identify yourself.